**Written instructions that Claude opens for matching jobs**

Some jobs come back again and again, such as reshaping a plate-reader export after every run or drafting a methods paragraph for every assay. The instructions for such a job can be written down, and Claude opens them whenever a task matches what they describe. That set of written instructions is called a skill, the term used in the Claude Academy course AI Fluency for Scientists (beta).